A computer science student, Tomasz, is building a small Claude Code plugin for a class project. He wants to know which line of the configuration tells Claude Code which plugin is which, and whether he can skip it.

That line is the `name` field of `plugin.json`, the plugin's manifest, and he cannot skip it: the plugin-dev manifest reference marks `name` as required. Its value is a string in kebab-case, meaning lowercase words joined by hyphens:

```json
{
  "name": "test-automation-suite"
}
```

The name is the plugin's unique identifier, and the reference lists three uses for it. Claude Code uses it to identify the plugin, it is used to detect conflicts with other plugins, and it can optionally namespace the plugin's commands. Tomasz adds the field to `.claude-plugin/plugin.json` with a kebab-case value of his own.